**A big bulk delete of project files failed, and the number of individual audit records is lower than the number of files we asked to remove. Is anything logged about the gap?**

Yes. The Compliance API activity feed (`GET /v1/compliance/activities`) has the type `claude_project_file_bulk_deletion_audit_truncated` (object name `ClaudeProjectFileBulkDeletionAuditTruncated`). It records that a bulk request to delete files from a Claude project failed with more files requested than were individually recorded in the audit log.

The record carries `claude_project_id` and two counts. `requested_count` is the total number of files the request asked to delete, and `audited_count` is the number of files that received an individual audit record. Subtracting `audited_count` from `requested_count` gives the number of requested files that have no record of their own.